**Q: Reviewing a PR on the Anthropic SDK for Go. It never validates the response or its inputs. Do I flag that?**

Generally no. The anthropic-sdk-go `REVIEW.md` says not to report a missing runtime check of an API response, a missing runtime type check of input the caller's types cover, or missing client-side validation, and not to suggest one as an idiom or for robustness. There are two exceptions: a value that decides a security or permission question, and reading into an error body that may not be an object, where that read would otherwise throw (the fields it reads still pass through as-is). Reviewers also don't report what an application can do to its own process, credentials or telemetry.